**Q: I'm running an unattended job with the TypeScript Agent SDK, so no human is around to click approve. How should permission prompts be handled? I'd like to keep auto mode working.**

Use the `permissionPrompts: 'none'` option, added in Claude Agent SDK for TypeScript 0.3.259 for sessions with nobody to answer prompts:

```ts
permissionPrompts: 'none'
```

Pay attention to the direction of the decision: the option auto-denies permission prompts. It does not approve them, so an action that would have needed a person's answer is refused. It also leaves auto mode's permission classifier enabled, so you can combine the option with auto mode as you intend.